**Q: I'm a first-year grad student and I honestly can't see what my project is assuming. How does the Bio-Research plugin draw that out?**

The Risk Assessment and Assumption Analysis skill in Anthropic's Bio-Research plugin tells Claude to ask six questions during Phase 2, when assumptions are listed:

1. "What must be true about the biology for this to work?"
2. "What must the technology be able to do?"
3. "What about the experimental design—what assumptions are built in?"
4. "What about the analysis—can it deliver what's needed?"
5. "If everything works, can the findings be validated?"
6. "Will the findings be interpretable and meaningful?"

The aim is a list of every assumption from the project's inception through its conclusion.